**Stopping a typed command from expanding in Claude Code**

There are two ways for a Claude Code hook to keep a user-typed command from turning into a prompt. It can return `decision: "block"` with a `reason` for the user to read, or it can exit with code 2, which puts its stderr text in the block message by the same route. With no `decision` field, the command goes ahead. To give Claude a string of extra context next to the expanded prompt, the hook returns `additionalContext`. These controls belong to the `UserPromptExpansion` event.